Two researchers at Noor's lab cannot bring their existing Claude accounts into the lab's organization. One shares her account's space with other people, and the other has piled up a large amount of material.

Noor, the administrator, can read the cause in the Compliance API. She queries `GET /v1/compliance/activities` for `account_migration_failed` records and looks at `failure_reasons`, where "source" refers to the member's personal account.

Four values share one meaning: `source_equals_target`, `source_not_personal_org`, `user_not_member_of_source` and `user_not_sole_member_of_source` all say the account is not a single-member personal account that can be migrated. A fifth value, `source_too_large`, says the personal account holds more data than a migration can move.

Noor sorts her replies accordingly. Any of the first four gets an explanation about the kind of account, and `source_too_large` gets one about the amount of data.